**Porting a Claude streaming loop from sync Python to `AsyncAnthropic`. What has to change?**

Two keywords. In the Anthropic Python SDK, `stream=True` on `client.messages.create(...)` returns an iterable of Server-Sent Events (SSE), and every event carries a `type` attribute. The sync `Anthropic` client iterates with a plain `for event in stream:`. The async client needs `await` on the call and `async for` on the loop:

```python
import asyncio
from anthropic import AsyncAnthropic

client = AsyncAnthropic()


async def main() -> None:
    stream = await client.messages.create(
        max_tokens=1024,
        messages=[{"role": "user", "content": "Hello, Claude"}],
        model="claude-opus-5-6",
        stream=True,
    )
    async for event in stream:
        print(event.type)


asyncio.run(main())
```

The arguments, including `stream=True`, stay identical across both clients.